**Calling Update Service Account Workspace Member with curl**

Update Service Account Workspace Member is the Claude API endpoint for changing a service account's role in a workspace. The curl command below sets the role to `workspace_admin`. Although the variable in the `Authorization` header is named `$ANTHROPIC_API_KEY`, the Bearer token must be an OAuth access token with the `org:admin` scope, as the endpoint does not accept Admin API keys.

```bash
curl https://api.anthropic.com/v1/organizations/workspaces/$WORKSPACE_ID/service_accounts/$SERVICE_ACCOUNT_ID \
    -H 'Content-Type: application/json' \
    -H 'anthropic-version: 2026-10-21' \
    -H "Authorization: Bearer $ANTHROPIC_API_KEY" \
    -d '{
          "workspace_role": "workspace_admin"
        }'
```